The ToolUniverse integration for Claude, a desktop extension in the Claude Desktop App with a library of 600+ vetted scientific tools, counts data scientists, ML engineers, and platform and infrastructure engineers among its intended users. It offers them three things: access to domain-specific tools without custom development, rapid prototyping of AI agents for science, and integration of scientific data into ML workflows.